"If a contract has exactly one problem that would make you refuse to sign it, what is it?" This question, headed "The one thing", comes after two other topics put to teams lacking a playbook. One is governing law: preferred, acceptable or never. The other is term and termination, meaning notice for termination for convenience, the longest auto-renewal notice-to-cancel the team will accept, and termination fees. All three appear in the commercial-legal plugin's cold-start interview in Anthropic's claude-for-legal repository.